# Questions and answers: return types in the Zoom Video SDK for Windows

These answers draw on the Windows API reference bundled with the partner-built Zoom plugin for Claude.

**Do admin actions return an error code?**
No. The five methods on `IZoomVideoSDKUserHelper` each return a plain `bool`. That applies to `removeUser(user)`, which kicks a user from the session, and `makeHost(user)`, which transfers the host role. It also applies to `makeManager(user)` and `revokeManager(user)`, which promote and demote managers, and to `changeName(user, name)`, which renames a user.

**What about custom signals?**
The command channel, `IZoomVideoSDKCmdChannel`, returns `ZoomVideoSDKErrors` from both of its methods. `sendCommand(user, command)` reaches one user and `sendCommandToAll(command)` broadcasts to everyone. The channel carries no more than 60 messages per second.

**What type are device names and IDs?**
They are `const zchar_t*`. Both `getDeviceId()` and `getDeviceName()` return that type.

**Does that differ between cameras, microphones and speakers?**
It does not. `IZoomVideoSDKCameraDevice`, `IZoomVideoSDKMicDevice` and `IZoomVideoSDKSpeakerDevice` share the same three methods. The third, `isSelectedDevice()`, returns a `bool`.

**Where do these objects come from?**
The SDK entry point `IZoomVideoSDK` provides `getUserHelper()` and `getCmdChannel()`. Device objects come from lists: `getCameraList()` on the video helper, and `getMicList()` and `getSpeakerList()` on the audio helper.